"Can I still return it?" is a question that depends entirely on what came before. Sent alone, it leaves Claude with no way to tell that "it" is the rain jacket a customer described one message earlier. This gap appears whenever an app forwards only the newest message, and its cause is that the Claude API doesn't retain previous messages. Including the whole conversation with the question gives Claude the message in which the jacket was first mentioned.